**Q: My tool result holds three content blocks and I marked the second one for prompt caching. I remember nested markers being fine in the Claude API. Did the rule change?**

Yes, on May 1, 2025. From that date, cache control had to be specified directly in the parent `content` block of `tool_result` and `document.source`.

One nested position was still tolerated for backward compatibility. If the API detected cache control on the last block in `tool_result.content` or `document.source.content`, it automatically applied that cache control to the parent block instead. Cache control on any other block in those two locations resulted in a validation error.

Under that rule, your second block of three triggers the error, and the third would have been moved up to the parent. The fix is to put the cache control on the parent block.